# Questions and Answers: Separating the Parts of a Prompting Task

These answers draw on Anthropic's "Best practices for prompt engineering for 2026" (November 10, 2025), which describes several ways to keep data, reasoning and task stages distinct.

**Does data in a prompt need XML tags around it?**
For most use cases it does not. The article says that modern models are better at understanding structure without such tags, and that clear headings, whitespace and explicit language work just as well with less overhead. A prompt can simply say "Using the athlete information below..." instead of tagging the data like this:

```
<athlete_information>
- Height: 6'2"
- Weight: 180 lbs
- Goal: Build muscle
- Dietary restrictions: Vegetarian
</athlete_information>
```

**When might tags still help?**
The article lists three cases: extremely complex prompts that mix multiple types of content, a need to be absolutely certain about content boundaries, and work with older model versions.

**How can reasoning be kept apart from the answer?**
Structured chain of thought does this with tags. Chain of thought prompting requests step-by-step reasoning before the answer, and the article's structured sample for a donor email places the reasoning in `<thinking>` tags and the finished message in `<email>` tags. The two other common implementations do not separate reasoning with tags. The basic form adds "Think step-by-step," and the guided form lays out specific reasoning stages.

**What if the stages should be fully separate?**
That is prompt chaining, and a single prompt cannot implement it. Each stage gets its own prompt, and the output of one feeds into the next instruction. Workflows or programs typically run the sequence, although someone can enter each prompt manually once a response has come back.